**Q: Our bot will use Claude's web fetch tool on a mix of short articles and huge API reference pages. Any rule of thumb for estimating, and a way to count fetches afterward?**

Estimate from page size. An average webpage of 10 kB uses roughly 2,500 tokens, and a large documentation page of 100 kB uses roughly 25,000 tokens. Four average pages plus one large reference page would therefore come to about 35,000 tokens, billed at standard token rates with no added fetch fee on the Claude API.

For the count, read `usage.server_tool_use.web_fetch_requests` in the response:

```json
{
  "usage": {
    "input_tokens": 25039,
    "output_tokens": 931,
    "cache_read_input_tokens": 0,
    "cache_creation_input_tokens": 0,
    "server_tool_use": {
      "web_fetch_requests": 1
    }
  }
}
```